Prompt caching controls are absent from Claude for Foundation Models, the Swift package (beta) that plugs Claude into Apple's Foundation Models framework. Two settings are affected: the cache TTL, which is the lifetime of cached content, and the placement of cache breakpoints in a prompt. A developer can configure neither. Caching still takes place, since the package applies it automatically, but Apple's provider protocol has no way to express caching controls, so the package offers none.